# Decision guide: keep or replace the Claude Opus 4.8 house design style

When Claude Opus 4.8 designs a web UI or a slide deck, it starts from a consistent default look. Backgrounds are warm cream or off-white, around `#F4F1EA`. Display type is a serif such as Georgia, Fraunces, or Playfair. Some words are accented in italics, and the accent color is terracotta or amber.

**Does the default suit the brief?** For editorial, hospitality, and portfolio work it reads well, so you can leave it in place. For dashboards, dev tools, fintech, healthcare, or enterprise apps it is a poor fit and should be replaced.

**Will a short correction replace it?** The default persists, and generic instructions like "don't use cream" or "make it clean and minimal" tend to move Claude Opus 4.8 to another fixed palette without producing variety. Two other approaches work reliably.

**Do you already know the look you want?** Write it out as a concrete alternative, because Claude Opus 4.8 follows explicit specs precisely. The spec can cover visual direction, an exact hex palette, typography, corner radius, spacing, the order of page sections, and button hover transitions.

**Is the look still open?** Have the model propose options first, which breaks the default and gives users control:

```text
Before building, propose 4 distinct visual directions tailored to this brief (each as: bg hex / accent hex / typeface — one-line rationale). Ask the user to pick one, then implement only that direction.
```

Choose this route as well if you previously relied on `temperature` for design variety. It yields meaningfully different directions across runs.